**`tools` in an agent update: what survives**

`tools` (C#, Go: `Tools`) is replaced by an agent update in Claude Managed Agents on Amazon Bedrock (beta), so the update must carry everything in it that you want to keep. A `configs` entry missing from the update is dropped. Its tool then follows the toolset's settings, and those include whether the tool is enabled. Omit an entry whose job was to disable a tool, and that tool can become enabled.